# Lab exercise: compare a Python listing with the JSON behind it

**Setup.** You need a Claude Enterprise organization (the Plugins API is unavailable to Claude Console organizations and to those with HIPAA readiness enabled) and an Enterprise Admin API key with `read:plugins` in `ANTHROPIC_API_KEY`.

**Step 1.** Run this with the Python SDK. It lists plugins, the packages that extend Claude for members, from the marketplaces that your organization owns, newest first.

```python
client = anthropic.Anthropic()

plugins = client.organization.plugins.list(owner_type="organization", limit=20)

for plugin in plugins:
    print(f"{plugin.id}: {plugin.name}")
```

**Step 2.** Count the lines. An organization with 45 such plugins sees 45, because iteration requests further pages when needed and `limit=20` only sizes each page.

**Step 3.** Study a shortened list response.

```json
{
  "data": [
    {
      "type": "plugin",
      "id": "plugin_01Hq3vX8kZcN2mB7pR4tY9wL",
      "name": "sales-toolkit",
      "display_name": "Sales Toolkit",
      "description": "Account research and call prep for the sales team.",
      "served_version_id": "pluginver_01Km7tL4pR9xF5sU2zV3jP6q",
      "served_version_pinned": true,
      "latest_version_id": "pluginver_01Jd5sK2nQ8wE4rT6yU1iO3p",
      "manifest_version": "1.4.0",
      "created_at": "2026-09-01T17:04:11Z",
      "updated_at": "2026-09-15T14:12:30Z"
    }
  ],
  "next_page": "page_xK9f2LqT7vNw3pRzBd8sHy"
}
```

**Questions and answers.**

1. *What would the loop print for this record?* It prints `plugin_01Hq3vX8kZcN2mB7pR4tY9wL: sales-toolkit`. The loop uses `name`, and `Sales Toolkit` lives in the separate `display_name` field.
2. *Where are the records and the paging token?* Plugin objects fill the `data` array, and `next_page` sits beside that array.
3. *Are members served the newest upload?* They are not. The served and latest version IDs differ and `served_version_pinned` is `true`, so an earlier version is pinned while a newer one is stored unserved.
4. *Which other fields describe this record?* `type` is `plugin`, `manifest_version` is the string `"1.4.0"`, `description` holds a short summary, and `created_at` and `updated_at` hold timestamps.